`keyword-intent` is the skill in Automations.app's Keyword Research Skills plugin that classifies keyword intent. The plugin's Claude marketplace listing says it does so using SERP (search engine results page) evidence, mixed-intent flags and page-format recommendations. It is to be used before choosing a landing page or briefing content.